**Does rating a Claude Code session opt me in to training?**

Rating a session in Claude Code has no effect on an account's data training preferences. Agreeing afterward to let Anthropic look at the session transcript does not alter those preferences either, and neither the rating nor the submitted transcript can be used for training Anthropic's AI models. These guarantees apply to all responses to the session quality survey, the prompt that reads "How is Claude doing this session?"